"Stream-first" is an ordering pattern for Claude Managed Agents sessions: open the session's SSE (server-sent events) stream before sending the user message. The stream delivers only events that occur after it opens. In the Java SDK's beta namespace, `streamStreaming` opens it, and iterating it directly needs Java SDK 3.3.0 or later.

```java
try (var stream = client.beta().sessions().events().streamStreaming(session.id())) {
    client.beta().sessions().events().send(session.id(), EventSendParams.builder()
        .addEvent(BetaManagedAgentsUserMessageEventParams.builder()
            .addTextContent("Summarize the repo README")
            .build())
        .build());
    for (var event : stream) {
        // handle each event
    }
}
```